`UpdateMemoryStore` is required for all four of these memory routes on Claude Platform on AWS, where AWS IAM actions use the `aws-external-anthropic` prefix:

```text
POST   /v1/memory_stores/{id}/memories
POST   /v1/memory_stores/{id}/memories/{id}
DELETE /v1/memory_stores/{id}/memories/{id}
POST   /v1/memory_stores/{id}/memory_versions/{id}/redact
```

They create a memory, update one, delete one and redact a memory version. `DeleteMemoryStore` applies to none of them, so denying `Delete*` stops neither deletion of a single memory nor redaction. Denying `Create*` likewise still allows new memories.